# Troubleshooting: Claude Cowork pickers don't show what you expect

These entries cover accounts where the Claude message box lists **Chat** and **Cowork** separately. Two pickers sit below the message box. One sets the approval mode, which governs when Claude asks you before an action such as using a connector. The other selects a project or folder.

### An approval mode is grayed out

The modes are **Manually approve** (shown as **Manual**), **Automatically approve** (**Auto**), and **Skip all approvals** (**Skip**). Gray means the model you have selected can't be used with that mode.

### Skip all approvals isn't listed

On Team and Enterprise plans, an admin controls which modes members receive. **Skip all approvals** shows up only once an admin has allowed it.

### Automatically approve isn't listed

Team and Enterprise members see this mode unless it has been turned off for the organization.

### There is no approval mode picker

When a Team or Enterprise organization makes neither **Automatically approve** nor **Skip all approvals** available, the picker doesn't appear.

### It isn't clear what a mode does

Hover over the mode in the menu to see its description.

### The picker says Project and offers no folders

You are on claude.ai, where this picker lists your projects. Folders on your computer need Claude Desktop. There, select **Cowork**, click **Project or folder**, and choose a listed folder or use **Add folder** at the end of the menu to browse.